A wine distributor's sales assistant runs on Microsoft Foundry, and a sister team is porting it to Google Cloud. Both deployments resend refused requests to a second Claude model, and the porting engineer asks whether the discount on re-caching the catalog will survive the move.

It will. Fallback credit, which lets a retry redeem a refusal's credit token and avoid paying twice to cache a conversation, is available in beta (header `fallback-credit-2026-07-01`) on the Claude API, Amazon Bedrock including bedrock-runtime, Claude Platform on AWS, Microsoft Foundry, and Claude Models on Google Cloud in both the Anthropic managed and Google managed forms.

One platform difference matters for the port. Claude Models on Google Cloud (Google managed) and Amazon Bedrock have no workspaces, so there the token is bound to the caller identity. If the engineer chooses the Google managed option, she designs the retry with that binding in mind.